Dana has just been made owner of her agency's new organization in Claude for Government, and staff are already asking when they can start. She has been keeping a spreadsheet of setup tasks guessed from emails, and she has no idea whether it is complete.

The **Readiness** page in the organization admin portal replaces that spreadsheet. It shows what the organization still needs before its members can use Claude, and where each item is resolved. Its checks cover the organization's activation, seat tiers, credits, spend caps, models, seats and enabled products. The page is written for organization owners in two positions: those setting up an organization for the first time, as Dana is, and those who need to find out why their users are unable to use Claude. Dana opens it from **Settings > Readiness** and works down the unfinished steps.